When a member departs a Claude organization by their own action, the Compliance API activity feed can show what role they had up to that point, for instance "admin" or "user". That value sits in `previous_role`, which can be absent or null. Self-removal is recorded under the activity type `org_user_left`, while a user being removed from the organization is recorded as `org_user_deleted`. Both come from GET `/v1/compliance/activities`.